Swapping MCP servers from a TypeScript Agent SDK application replaces a limited set rather than every server in the session. The replacement applies to in-process SDK servers and to servers that the same method added earlier. To see the outcome, inspect the returned `McpSetServersResult` for additions, removals and errors. The method that performs the swap is `setMcpServers()` on the `Query` object that `query()` returns.

```typescript
// q is the Query object; servers is a Record<string, McpServerConfig>
const result = await q.setMcpServers(servers);
console.log(result);
```